**Case sequence: Claude Opus 5.5 and Optiver's timestamp pitfall**

Optiver, a global trading firm, runs a market-data evaluation in which a model receives trade messages from several data feeds and must say which are worth combining.

1. **The hazard.** The messages carry nanosecond timestamps that must be analyzed without losing precision. Humans and models alike often convert them to standard floating-point data types. That conversion rounds the values and distorts the later analysis with a timing pattern that isn't real.
2. **The first calculation.** Claude Opus 5.5 noticed that its initial result showed an unusually regular pattern.
3. **The check.** It looked at the original timestamps and found the rounding.
4. **The rerun.** It repeated the comparison at full precision.
5. **The score.** Opus 5.5 earned 96.3% of available marks, against 93.2% for Claude Opus 5, used 39% fewer output tokens and placed first among the eight models Optiver tested.
6. **The reaction.** Rohan Mirchandani, Senior AI Engineer at Optiver, said: "We knew that it was a specific item that no prior model had picked up on during any eval, so it was interesting and exciting to see a model find it and handle it correctly."
7. **The consequence.** The pitfall was one of the last things models consistently failed in the analysis eval, which left the benchmark near saturation, with little remaining that models fail. Optiver planned to build a harder eval in the same domain.

Optiver saw lower token use in a separate test as well. On its agentic coding suite, where run-to-run results vary more, both models ran at high effort, and Opus 5.5 equaled Opus 5's judged quality while taking 31% fewer agent turns and producing 21% fewer output tokens.